**Why bring a model into writing instructions meant for a model?**

A Skill author faces two questions: what does the agent need to be told, and how should it be phrased so the agent acts on it? Claude models can handle both, since they are able to work out which information agents require and to write agent instructions that are effective. For that reason, the most effective way of developing an Agent Skill, whose instructions live in `SKILL.md`, has Claude itself involved in the authoring.